When an Anthropic OpenTelemetry destination is disabled and no longer receives deliveries, Terraform can show who turned it off, a caller or the API, and the API's reason if the API was responsible. The answer appears as one of the nested options `sustained_failure`, `redirect`, `invalid_address` or `caller`. These sit under `state.disabled.reason` in the `anthropic_telemetry_destination` data source of Anthropic's Terraform provider, and the attribute is read-only.